Red Team Access and Specialized Access are the two organization-only tiers of Anthropic's Cyber Verification Program (CVP), alongside Defense Access. An applicant for either one who qualifies for a lower tier receives access to that lower tier while Anthropic reviews the rest of the application. For example, a penetration testing firm that applies for Red Team Access and qualifies for Defense Access is granted Defense Access while the Red Team review continues.